**Why would the `offline_access` scope change how I relink an active customer?**

That scope decides whether the connection carries a refresh token, and the relinking procedure in Linked billing (Claude Platform OAuth, in beta) branches on that. When the customer approved `offline_access`, their connection has a refresh token, and the order is fixed: unlink the customer, then have them approve again. When they didn't approve it, there is no refresh token, and you leave the connection linked while they approve again with the same `scope`, unless an access token leaked.

What counts is the state of the connection, regardless of what your storage holds. A customer who approved `offline_access` still needs the unlink first even if your copy of the refresh token is gone.